**Q: Languages and frameworks for the CrowdStrike Falcon Foundry plugin?**

They depend on which part of the app is being built. With the CrowdStrike Falcon Foundry plugin installed, Claude writes serverless functions in either Go or Python. UI pages are built in React or Vue, using the Falcon Shoelace design system. Workflows for Falcon Fusion SOAR (SOAR stands for security orchestration, automation and response) are created as YAML. An app with all three parts could therefore combine a Python function, a React page and a YAML workflow, or pair Go with Vue instead.